**Q: Is there a master switch to stop all claude.ai plugins from coming into Claude Code on my laptop? And what happens to the ones already downloaded?**

The switch is `syncClaudeAiPlugins`. Set it to `false` in your user settings (`~/.claude/settings.json`) to turn off every synced plugin in that machine's terminal sessions:

```json
{
  "syncClaudeAiPlugins": false
}
```

An organization can set the same key in managed settings. Claude Code then stops downloading plugins from claude.ai. The ones it synced earlier are handled the next time you start Claude Code: it moves them to `~/.claude/plugins/.trash/` and no longer loads them. Synced plugins are those with an id of the form `<name>@synced`.